Measuring only the idle time after a response finishes understates how long a Claude prompt cache entry has been aging. The clock began earlier, when the request that wrote or read the entry started, and it kept running while the model generated. To decide between a 5-minute and a 1-hour time-to-live, add generation time to the pause that follows, and consider only requests with the same prefix. The resulting interval, from one request's start to the next one's start, is called the start-to-start gap.